The MCP Server Card Working Group cannot change the Model Context Protocol specification on its own. An additive spec change requires WG consensus first and Core Maintainer approval afterward. A breaking or fundamental spec change follows the same two steps and needs wider review as well. Expanding the group's scope requires approval from the Core Maintainers.